A brand manager knows that two of her company's style documents contradict each other, and that the sales team speaks differently from both. She wonders what an automated tool would do with the conflict. Tribe AI's Brand Voice plugin for Claude Cowork raises open questions for team discussion when it meets ambiguity it can't resolve. Its README names three such cases: conflicting documents, missing guidelines, and divergence between the stated brand and the practiced one. Every open question comes with an agent recommendation, a suggested answer from the plugin. The README calls the result a "confirm or override" interaction rather than a dead end: the manager's team discusses the question, then accepts the recommendation or chooses differently.